**Q: I'm subscribing to several participants in a loop with the Zoom Video SDK for Windows, and I keep getting a subscribe failure with value 6. I'm guessing I'm calling too fast and should pause between calls. Is that right?**

Your guess is correct. Value 6 of the `ZoomVideoSDKSubscribeFailReason` enum, which the `onVideoCanvasSubscribeFail` callback reports, is `ZoomVideoSDKSubscribeFailReason_TooFrequentCall`. The partner-built Zoom plugin's Windows Video SDK reference (in anthropics/knowledge-work-plugins) handles it by adding `Sleep(200)` between subscribe calls. Inside a loop over users, that puts the pause after each subscription:

```cpp
IZoomVideoSDKCanvas* canvas = user->GetVideoCanvas();
canvas->subscribeWithView(hwnd, aspect, resolution);
Sleep(200);
```

The next iteration then starts its subscribe call only after the wait.